A conference coordinator needs several hundred Zoom sessions set up today, and her developer planned to create them all under one host. Zoom limits meeting creates and updates to 100 per day per user, so that plan would stop partway.

The partner-built Zoom plugin's rate-limiting guide spreads bulk creation across several host users in round-robin fashion, which means taking each host in turn:

```javascript
const hosts = ['host1@co.com', 'host2@co.com', 'host3@co.com'];
let hostIndex = 0;

for (const meeting of meetingsToCreate) {
  const host = hosts[hostIndex % hosts.length];
  await zoom.request('POST', `/users/${host}/meetings`, meeting);
  hostIndex++;
  await sleep(100); // Prevent per-second burst
}
```

The expression `hosts[hostIndex % hosts.length]` cycles through the list, and each meeting is created with `POST /users/${host}/meetings`. The loop also sleeps 100 ms between requests to prevent a per-second burst, because account-level rate limits apply separately from the per-user daily limit.